**Q: I've shipped 64-bit builds of our Zoom Meeting SDK Windows app for a while and always remove `bin/aomhost`. A colleague says the 32-bit build keeps that folder and needs the runtime DLLs in it as well. Is she right?**

She is. For an x86 (32-bit) deployment, the Zoom plugin's deployment guide in Anthropic's knowledge-work-plugins repository says to copy the Microsoft Visual C++ runtime DLLs to both the `bin` and `bin/aomhost` directories. A file such as `vcruntime140.dll` therefore appears in two places in the package. Removing `bin/aomhost` is the instruction for x64 and ARM64 deployments, and it does not carry over to x86.